Claude for Apple Watch lets you talk with Claude from the watch, and it follows the voice recording sharing choice you made on your iPhone. That choice governs whether the audio of a conversation is shared with Anthropic. One option, "Ask each time," behaves differently on the watch: no prompt appears there, so nothing gets shared, and any recording is typically deleted within two days.